Clarifying questions from Claude at the start of a Claude Cowork task bring out details the user did not think to specify, according to Austin Lau of Anthropic. His June 2026 examples were which time period to look at, what "good" means for the task, and edge cases the user knows but Claude doesn't. He warned that the trap is assuming Claude already knows what is obvious to the user. By his estimate, five questions answered up front cost 30 seconds; gaps found afterwards cost time and tokens and are a pain to fix.